**Code review question: a colleague's pull request attaches a beta header to every fast mode call, including our Claude Fable 5.2 requests and our agents. Is it required for all of those?**

It isn't listed as required for them. Fast mode, Claude Platform's option for faster output at premium pricing, has one required beta header, `fast-mode-2026-02-01`, and the requirement covers a single combination: Messages API requests to Claude Opus 5, where fast mode is in research preview.

For Claude Fable 5.2, Claude Mythos 5.2, Claude Opus 5.6 and Claude Opus 5.5, no beta header is listed as required. The same goes for fast mode in Managed Agents. If your service also sends fast mode Messages API requests to Claude Opus 5, keep the header on that path.